Henrik, a retired teacher who organizes an alumni association, has just added a contact-keeping tool to Claude on his daughter's advice. He has no idea where to begin or what to ask for.

The tool is Bondery, a personal relationship manager plugin, and it includes a skill named onboarding for newcomers like him. Per the marketplace listing, onboarding introduces Bondery and the skills a person can use; the plugin's others are catch-up, get-to-know, reach-out, remember and share-person. The listing gives two occasions for running it. One is right after install, which is where Henrik stands now. The other is whenever the user asks what Bondery is or what it can do, so if he forgets in a month, that question is the occasion for the same introduction.